**Q: For the `slack_workspace_id` query parameter in the Claude Tag API, do I pass my `wrkspc_` ID? Slack only gives me something called a team ID.**

Pass the team ID. Slack's API uses "team" for what people call a workspace, so Slack's workspace ID and its team ID are the same value. It begins with `T`, or with `E` for an Enterprise Grid. An ID beginning with `wrkspc_` identifies a Claude Platform workspace and is unrelated.

Slack's own channel IDs begin with `C` or `G` and go in the `slack_channel_id` query parameter. In bodies and responses of the Claude Tag API (beta, Claude Enterprise only), these Slack values appear as `slack.workspace_id` and `slack.channel_id`.